HubSpot, Salesforce and Gong are the Go-to-market services that have connection guides in Claude Tag. The guides are named Connect HubSpot, Connect Salesforce and Connect Gong, and each covers only its own service. An admin uses one to learn how to create the credential as a dedicated identity for Claude, what to paste into the connect form, and which URL belongs in the **Allowed websites** value.